How does a building-management agent tell which diagnostic requests it may postpone? Its `test_air_handlers` tool runs for minutes, and it's requested in two ways: sometimes by Claude itself, and sometimes by code that Claude wrote to loop over floors. The developer has been guessing from the timing of the calls.

No guess is needed, because the Claude Messages API marks the origin. A `tool_use` block whose `caller` field names code execution came from Claude's code, through programmatic tool calling.

That decides the reply. Async tools let an application answer a direct call with `status: "running"` and send the outcome afterward, but a call from Claude's code can't be async. The handler should read `caller` first. When it names code execution, the handler answers with a final result, and it has about 4 minutes, the time the code waits, to do so.